Near 100,000 input tokens, the API's default, is where the commerce-prompt-caching skill recommends setting the trigger for server-side clearing of old tool results in long commerce-agents sessions. Every clearing has a cost: the messages after the cleared results are read again instead of coming from cache. The API removes the oldest results only from its own copy, leaving the deployment's stored history and thinking blocks intact. The feature is in beta, so its setting defaults to 0; it is `clear_tool_results_above_tokens` in `commerce_common/config.py`.